**Is it true that the header at the top of matter.md isn't the same for everyone who uses the commercial-legal plugin?**

Yes, that is correct. The `matter.md` template in the matter-workspace skill of the commercial-legal plugin (anthropics/claude-for-legal) opens with a work-product header, placed above the matter's title. Its wording is not fixed in the template, which holds only this placeholder:

```markdown
[WORK-PRODUCT HEADER — per plugin config ## Outputs — differs by role; see `## Who's using this` in the practice-level CLAUDE.md]
```

The header itself comes from the `## Outputs` section of the plugin config. It differs by role, and the role is set under `## Who's using this` in the practice-level CLAUDE.md, the file that holds the practice profile.